Kwame runs the booking system for a chain of climbing gyms. His Python assistant calls a schedule tool on a Model Context Protocol (MCP) server, and his first plan is to pass whatever the tool returns straight back to Claude unchanged.

That plan skips a required step. MCP and Anthropic's Messages API use different content blocks, so an MCP client has to translate the tool's output first. In the MCP Python SDK (2.4.0 or higher), that output is a `CallToolResult`. Kwame needs a function that turns its blocks into Anthropic content blocks, which then go into a `tool_result`, the block that answers Claude's `tool_use` request. A minimal version for text-only tools:

```python
def tool_result_content(result: CallToolResult) -> list[dict]:
    return [
        {"type": "text", "text": block.text}
        for block in result.content
        if isinstance(block, TextContent) and block.text
    ]
```

Images, resources and structured content each need their own handling.